# Timeline of a win-back draft, from request to apply

This sequence traces one hypothetical request through the marketing-campaigns skill (`merchant-agent/skills/marketing-campaigns/SKILL.md`) in the anthropics/commerce-agents repository, which instructs Claude in its role as merchant agent.

**Request.** An operator asks for a win-back, a send aimed at lapsed customers. This falls within the skill, which covers staged drafts of campaigns and ads: acquisition and seasonal pushes, win-backs, and pre-arrival, presale and last-call sends. It also covers choosing audiences and placements by intent, budget allocation across campaigns, and reviews of results with attribution caveats. A request for listing copy or an overall performance question would not need it.

**Shape.** Campaign shapes vary only in audience and objective. For the win-back, the audience is people inactive for a set period and the objective is their activity a month later. An acquisition push would instead name people who have never bought and first orders in the window. A pre-arrival or last-call send would name people with a date coming up and the add-on or sell-through to be moved.

**Voice.** If tone matters and no brand voice has been saved, Claude is to ask once and apply the answer from then on.

**Copy.** Product facts are drawn from `get_listing`, which returns the listing record, or from the operator. Any spec, savings amount or superlative that neither provides stays out of the text.

**Staging and approval.** The draft is staged and waits for a person to approve it.

**After the apply.** Claude is to say where the send now sits in the host's campaign system. Carrying out the send date and the spend belongs to that system.